A young logistics startup has never written down a list of topics for its legal reviews. Its first lawyer, Ruth, has a release coming that reaches customers in a second country, and she needs somewhere to start.

When a team has no review framework of its own, the launch-review skill in the product-legal plugin of Anthropic's claude-for-legal repository falls back on an 8-category default. The skill calls the categories "stable framing concepts". Within each one, it has Claude research the regulatory regimes that apply to the product's sector, audience and jurisdictions before calibrating severity. Its reason is that what blocks a launch in one jurisdiction or sector may be routine in another. The team's own calibration of what blocks is kept in `~/.claude/plugins/config/claude-for-legal/product-legal/CLAUDE.md`.